**Q: A bug got reported in our general Slack channel, but the data platform team owns that code. How do I get Claude working on it in their channel instead?**

Use Claude Tag's `!fork` command, which forks the thread into another channel, and include the fix prompt in the fork itself:

```text
@Claude !fork #data-platform in acme/data-pipeline, reproduce the bug described in the linked thread, fix it, and open a draft PR. Done means CI is green and the PR links back here.
```

Two conditions apply. The original channel and the target channel must both be public, and both you and Claude have to be in the target channel, which is `#data-platform` in this example.